**Q: We send Claude Code telemetry to our observability stack. Did 2.1.300 add any fields we should know about, especially around caching?**

A: Claude Code 2.1.300 extended its OpenTelemetry output in two places. The `api_request` event gained two fields, `cache_creation_5m_tokens` and `cache_creation_1h_tokens`, which split cache writes by lifetime.

Trace spans, meanwhile, gained attributes from the OpenTelemetry GenAI semantic conventions. The changelog gives four as examples rather than a full list: `gen_ai.provider.name`, `gen_ai.conversation.id`, `gen_ai.tool.name` and `error.type`. For caching questions, look at the `api_request` event; the GenAI attributes are on the spans.